**GitLab subgroup issue references in Claude Code**

*Our projects on gitlab.com live under subgroups, so issue references look like `group/subgroup/project#123`. Claude Code never turns those into links for me, though a teammate says GitLab links work for her. What's different?*

The number of path segments is the likely difference. Claude Code creates an issue link only for the two-part `owner/repo#123` form. A nested GitLab path such as `group/subgroup/project#123` has three parts, so it stays plain text.

Your teammate is probably seeing two-part references. When the repository's git remote is on gitlab.com and the terminal supports hyperlinks, Claude Code links `owner/repo#123` to `https://gitlab.com/owner/repo/-/issues/123`. For issues with a nested path, you have to open them yourself.